Amazon Bedrock applies three restrictions to Messages API requests that carry images for Claude. First, an `image` content block must use a base64 source, with the encoded image embedded in the request body; URL references and Files API `file_id` references are not accepted. Second, each image may be at most 5 MB, measured in its base64-encoded form. Third, the total request size allowed is lower. Within those bounds, vision (image input) is available for all Claude models on the platform.